Few emoji, little validation-forward phrasing, and plainly stated opinions: if long-form output has started to read this way, you are seeing the tendency of Claude Opus 4.8 toward direct, opinionated writing. Prose style might move whenever a new model arrives. Teams whose product relies on a specific voice should check their existing style prompts again, this time measured against how Claude Opus 4.8 writes.